**Skills in Anthropic's Product Management plugin**

The Product Management plugin in Anthropic's knowledge-work-plugins repository includes seven skills alongside its slash commands, each covering one area of product work. They are named `feature-spec`, `roadmap-management`, `stakeholder-comms`, `user-research-synthesis`, `competitive-analysis`, `metrics-tracking`, and `product-brainstorming`. Their subjects range from the structure of a product requirements document in `feature-spec` to brainstorming modes and session structure in `product-brainstorming`.